Picking a Sonnet or Opus model for a job that needs schema-conforming JSON leaves eleven choices. The four Sonnet IDs are `claude-sonnet-4-6`, `claude-sonnet-5`, `claude-sonnet-5-5` and `claude-sonnet-5-6`. The seven Opus IDs are `claude-opus-4-5-20251101`, `claude-opus-4-6`, `claude-opus-4-7`, `claude-opus-4-8`, `claude-opus-5`, `claude-opus-5-5` and `claude-opus-5-6`. Each accepts a plain JSON schema sent with the request, the Claude Platform feature known as structured outputs with a raw JSON schema.